**Q: What counts as "conversion" in the metrics-review skill? Only people paying?**

Payment is only part of it. In the metrics-review skill, which belongs to the product-management plugin in Anthropic's knowledge-work-plugins repository, conversion is the percentage of users who move from one stage to the next. The skill lists five common funnels: visitor to signup, signup to activation (the key value moment), free to paid (trial conversion), trial to paid subscription, and monthly to annual plan. The first two measure progress through signup and activation, while the remaining three concern paid plans.